**One request, both Google settings, one model**

You don't need separate requests to disable Google's data retention and data sharing for a Claude model while preparing for Enterprise Frontier Safeguards (EFS, beta) on Google Cloud. Set `claudeFeatureConfig.advancedAiEnabled` to `false`, set `dataSharingEnabledProvider` to `"MODEL_PROVIDER_UNSPECIFIED"`, place both inside `publisherModelConfig`, and list them in the mask:

```json
"updateMask": "claudeFeatureConfig.advancedAiEnabled,dataSharingEnabledProvider"
```

The call that takes this is `setPublisherModelConfig`. Its reach is narrow: a second model, a second endpoint, or a second project with a setting on needs its own request. Cyber Verification Program users check with their account team beforehand.